**From about 2× to more than 10×: prompt age sets the multiple**

Roughly 2× in one case and over ten times in another: both figures came from the same measured Claude migration, and the difference was the prompt's condition. A prompt with a little planted cruft produced the smaller gap. A long, heavily dated prompt produced the larger one, and there the move to a newer Claude model had hardly changed accuracy by itself. The step that recovered the accuracy, cleaning outdated content from the prompt, is the prompt audit. Expect a different multiple on a different app, and measure it there.